A support director receives the one-screen weekly summary of oncall activity, along with many colleagues outside the rotation. He notices that it never says which customer was affected or which engineer responded, and asks why. The weekly digest is the compact variant of the handoff report template in the `oncall-handoff` skill of the claude-tag-oncall plugin, written for a broad audience and grouped by service. The template's writing rules say that no customer names and no individual names go in that digest. The same rule covers restricted incident channels: the report links to such a channel and does not quote from it. The full handoff report differs from the digest on names, since its header lists the outgoing and incoming oncall and its open items name a person or team. The digest ends with a link to that full report.